How long should someone keep rewriting before blaming the test? A developer at an online baking school asks this about a Claude-powered sourdough coach. Its failures on starter hydration survived one rewrite of the reference notes, then a second, then a third, and every version reads as correct to him.

Eval hill-climbing, the loop of changing a Claude app and re-scoring it on a fixed eval, sets the threshold at three rounds. Once a single failure bucket (a group of failures sharing a cause or feature) has resisted three rounds of content that looks correct, its rubric gets re-read before round four is written. The rubric is the set of criteria the grader applies.

Should he change the hydration rubric, the fix does not stop there. He re-grades everything, which means every variant in place from its stored outputs, and quantifies the shift between old and new grades.